A publishing house wants Claude to check a fantasy trilogy for continuity errors in one pass. The three manuscripts total about 450,000 tokens, and the developer's pipeline uses Claude Sonnet 4.5 on Amazon Bedrock. The plan so far is to split the books into chunks.

The limit in play is the context window, measured in tokens, and on the `bedrock-runtime` endpoint it depends on the model:

| Models | Context window |
| --- | --- |
| Claude 4.6 and later | 1M tokens |
| Claude Opus 4.5, Claude Opus 4.1, Claude Sonnet 4.5, Claude Haiku 4.5 | 200k tokens |

Claude Sonnet 4.5's 200k tokens cannot hold the trilogy. A Claude 4.6 or later model, such as `global.anthropic.claude-opus-4-6-v1`, has room for it within 1M tokens. Bedrock's separate 20 MB cap on request payloads still applies.